A smart-home voice assistant gets asked to water the lawn, but none of its device functions controls sprinklers. The developer wants to log these gaps to decide which integrations to build next, and has been watching for failures that never appear.

The assistant uses the Claude API's tool search tool, which lets Claude search a catalog of deferred tools and load only the matches. A search with no matches isn't treated as an error. It returns an ordinary `tool_search_tool_search_result` whose `tool_references` array, the list of discovered tools, is empty:

```json
{
  "type": "tool_search_tool_result",
  "tool_use_id": "srvtoolu_01ABC123",
  "content": {
    "type": "tool_search_tool_search_result",
    "tool_references": []
  }
}
```

To record the gap, the logger checks for an empty `tool_references` array. The separate content type `tool_search_tool_result_error` signals a search that failed during execution, for example on a malformed regex pattern.